In a beekeeping advisor, the Java code that routes Claude's function requests compares the requested name with `"GetWeather"`, the name of the class, and never finds a match.

The Anthropic Java SDK names a class-based tool after the simple name of its class, converted from camel case to snake case with every letter lowercase. `GetWeather` is registered as `get_weather`. Claude's tool calls carry that name, and `toolUseBlock.name()` on a beta `BetaToolUseBlock` returns it, so the comparison should read:

```java
if ("get_weather".equals(toolUseBlock.name())) {
    GetWeather tool = toolUseBlock.input(GetWeather.class);
}
```

A developer who wants another name annotates the class with `@JsonTypeName`:

```java
@JsonTypeName("hive_forecast")
static class GetWeather {
    public String location;
}
```

The SDK applies no conversion to the annotation's value. It uses the text exactly as written, so the routing code would then compare against `"hive_forecast"`.